**How to handle a line item with no price history**

The proposal-builder skill in Anthropic's Small Business plugin normally supports a price with comparables, meaning earlier jobs listed with dates and amounts. Its output template, which shapes the review message shown to the owner, tells Claude always to show them, since they let an owner approve a price in ten seconds instead of rebuilding it from scratch. Sometimes one line has no such support. The template handles that case as follows.

1. Confirm that the line is open. The case applies when the owner's history holds no comparable for it and the rate card has nothing for it either.
2. Present the rest of the proposal as complete.
3. Write the total as the priced amount plus the name of the open item.
4. Leave the line itself blank.
5. Make the ask trivial by requesting that one number from the owner.

The template's made-up example shows the result:

```
## Proposal — Corwin & Bay, controls upgrade

**USD 12,400 + controls integration** · Everything priced except one line.

Line 4 — Controls integration: $______

No comparable in your history and nothing in the rate card. Give me a number
and this is ready to go. Everything else is built.
```

The template's general rules on sending are separate from this ask. A review ends with one send question, phrased as a single yes-or-change and not as a checklist of options. Nothing is to be sent without an explicit yes from the owner. The stated reason is that a priced document commits the owner's money, calendar and reputation.